A developer who pulls structured data out of text with Claude on Amazon Bedrock may not want to write a new, detailed JSON schema for every job. One alternative is to move the description of the data into the prompt and keep a single generic tool that takes an object of any shape. The Claude Academy course "Claude with Amazon Bedrock" names that tool `to_json` and calls the method the flexible schema approach. A dedicated schema still produces somewhat better results.